Volunteers at a food bank use an agent that looks up grocery donation pages. The maintainer wants one function that sees each address before the browser goes there, and needs to know its shape and where to attach it.

That function is the URL policy of the browser toolset, in beta in the Claude Python and TypeScript SDKs. The SDK calls it before your driver's `navigate`, passing the call's context and the URL exactly as Claude wrote it. It goes in through the constructor of the driver, here `MyBrowser`, a subclass of `BetaAbstractBrowserToolset20260801` wrapping your browser `backend`.

```python
def url_policy(context: BetaURLContext, url: str) -> None:
    if not is_allowed(url):  # your own rules
        raise ToolError(f"blocked: {url} is not on an allowed host")

browser = MyBrowser(backend, url_policy=url_policy)
```

TypeScript uses `function urlPolicy(ctx: BetaURLContext, url: string): void` and `new MyBrowser(backend, { urlPolicy })`. The policy covers `navigate` URLs only.